Four real estate actions do not go ahead from Claude without the user's approval when deals are worked in TurboOffice. Paper is not sent for signatures, paper already out for signatures is not voided, an offer is not ended and a contract is not recorded until the user agrees. These approval steps belong to the Turbooffice plugin in the Claude marketplace, whose tools can read deals, change them, and send email to the user's teammates and clients.